The betas `managed-agents-2026-04-01` and `self-hosted-2026-12-01` must both be sent when you filter scheduled deployments (timed agent runs) by creator on self-hosted Claude Managed Agents. Without the pair, the server lists everyone's deployments. The filter is the `created_by_ids[]` query parameter, whose value is the person's percent-encoded subject from your identity provider. The subject `server` selects deployments created with the server API key:

```
created_by_ids[]=server
```

Review that list whenever a departing person had the key.